Priya works in procurement for a publisher, and her legal team accepted a supplier's AI terms that differed from their usual stance. She asks whether the company's AI policy still describes things correctly.

A sweep with the policy-monitor skill, part of the ai-governance-legal plugin in the GitHub repository anthropics/claude-for-legal, examines this. For signed or approved vendor AI reviews, the skill has Claude extract the vendor added, the data use terms agreed to, and any accepted AI-specific provisions that differ from the standard positions recorded in `~/.claude/plugins/config/claude-for-legal/ai-governance-legal/CLAUDE.md`.

Two kinds of finding get flagged. One is an added vendor whose data use terms the policy should reference, with wording such as "we use third-party AI services and ensure they do not train on our data". The other is an approved deviation from standard positions that the policy implies the company holds.